**Keeping untrusted onboarding documents in one tier**

Because onboarding documents are considered untrusted, one template in Anthropic's `anthropics/financial-services` repository confines contact with them to a single tier out of three. That tier is `doc-reader`. Neither of the other two, `rules-engine` / Orchestrator and `escalator`, handles the untrusted files. This arrangement, called three-tier isolation, belongs to the KYC Screener managed-agent template.